`CLAUDE_CODE_DISABLE_ACCOUNT_DIALOG=1` turns off the "This session belongs to another account" dialog in Claude Code, Anthropic's agentic coding tool. The variable arrived in version 2.1.339, which also gave that dialog a "don't ask again" choice. The same release added a prompt in the terminal that appears before a conversation continues on a different account or organization than it started on. That prompt offers three options: exit, change login, or continue in a copy.